**Why are my Claude cache token counts zero in a small test?**

*I tried a four-message test on `claude-opus-5-6` with `cache_control` set and a system message at the end of `messages`. Both cache counters read 0. Did the system message disable caching?*

Most likely the test is just too short. Prompt caching in the Claude API applies only after the conversation meets the minimum cacheable prompt length. A few brief messages fall under that threshold, so `cache_creation_input_tokens` and `cache_read_input_tokens` both remain 0 even with caching enabled.

The mid-conversation system message (the `role: "system"` entry) isn't the cause: appending one leaves earlier turns unchanged. Keep `cache_control` in the requests and check the two counters again after the conversation has grown past the minimum.